The workspace trust dialog in Claude Code gates the `extraKnownMarketplaces` entries, which register plugin marketplaces, in a repository's `.claude/settings.json`. An interactive session registers such a marketplace only once the contributor has accepted the dialog for that folder. Non-interactive `-p` runs honor the entries in two cases: the user accepted trust for the folder interactively earlier, or the folder's `hasTrustDialogAccepted` flag is set in `~/.claude.json`.